Tracing which conversations fed into one of Claude's usage summaries isn't something a data export lists for you. Each monthly recap, the report under Reflect in Settings for Free, Pro, Max, and Ultra accounts, is generated from your chats and your cloud sessions and tasks. When you export your Claude data, saved recaps are included, while the list of chats that each recap used is omitted.